The software architects at etoro, the multi-asset social trading and investing platform, work alongside one of the company's internal agents built on Claude Code. Anthropic's etoro customer case study describes a job this agent handled when the architects needed 577 repositories mapped to business domains and owners. The agent did the mapping, built a verification program, and then messaged each architect to review the results. It is one of more than 20 agents that etoro has put to work across the company.